**Q: Our MD wants to use the pipeline from the deal-tracker skill in Anthropic's investment-banking plugin for revenue forecasting. Is that an intended use, and should we log what buyers tell us too?**

Yes on both counts. The deal-tracker skill (repository anthropics/financial-services) says the pipeline view should show deal stage, size and likelihood, and it describes that combination as "useful for revenue forecasting". On the second question, the skill says to keep notes on buyer or investor feedback. Its stated reason is that "patterns in feedback inform strategy adjustments". So the pipeline view carries three attributes that support forecasting, while the feedback notes serve a different purpose, which is adjusting strategy.